**When eager tool execution waits, and when calls can repeat**

An Anthropic Python SDK tool runner set to `stream=True` and `run_tools_eagerly=True` normally starts tools mid-stream, but in one situation every call in the reply waits for the loop body to finish. The calls that were pending are held and then executed, and this occurs regardless of whether a previous runner executed them before, so a tool may run twice. The situation is a turn with waiting calls being continued through a token of the beta `resumption` feature.